**Letting colleagues find the company's Claude organization themselves**

Staff at a regional newspaper keep signing up for Claude with their work email and only later learn that the paper already has a Team organization. The managing editor, Ingrid, is tired of tracking them down and sending invitations one at a time.

Organization discovery fits this case. It's available on Claude Team and Enterprise plans and takes effect once discoverability is enabled for the organization. After that, colleagues whose email domain matches can find the organization during signup and request to join. No invitation is needed.

Ingrid still decides how open the door is. She can configure whether these people are added automatically or need approval first. If she wants to look at each request before a reporter joins, she chooses approval. If any colleague on the domain is welcome, automatic joining saves her the review.